**Q: I heard the Claude for Healthcare fraud-detection skill only works on Medicare claims. True?**

That's mistaken. The skill supports both Medicaid and Medicare. One flag, `lob` (line of business), routes the right reference material for each line: the NCCI (National Correct Coding Initiative) tables, the state exclusion lists and the state policy text.

The line of business also appears as the last argument when the deterministic screen is run by itself, as in this Medicaid example from the skill's README:

```bash
node scripts/screen.js "$CLAUDE_HEALTHCARE_DATA/fraud-detection/data-cache/corpus.duckdb" 2026q3 medicaid
```